The tax-season-organizer skill's year-end 1099 example, in Anthropic's Small Business plugin, counts a contractor's IRS Form W-9 as on file when an EIN (employer identification number) is recorded in QuickBooks. Contractors lacking one go on a "Missing W-9 action list" and must provide a W-9 before the business can file. For Northwind Design, a sample payee found only in PayPal, the full legal name is unknown and has to be obtained first. The list links the form at https://www.irs.gov/pub/irs-pdf/fw9.pdf.